A school cafeteria's meal-planning agent works entirely from spreadsheets that staff provide. Searching the internet or opening web pages plays no part in the job, and the developer wants both abilities switched off while the other built-in tools remain.

Claude Managed Agents provides its built-in tools as one `tools` entry, `agent_toolset_20260401`. In the Ruby SDK (beta namespace), a `configs` array on that entry sets `enabled: false` for `web_fetch` and `web_search`. The same entry can also carry `default_config: {permission_policy: {type: "auto"}}`.

```ruby
agent = client.beta.agents.create(
  name: "Meal Planner",
  model: :"claude-opus-5-6",
  tools: [
    {
      type: "agent_toolset_20260401",
      default_config: {permission_policy: {type: "auto"}},
      configs: [
        {name: "web_fetch", enabled: false},
        {name: "web_search", enabled: false}
      ]
    }
  ]
)
```

Setting `enabled` to true on either web tool is meant for jobs that, as described, need the web. General-purpose or open-ended jobs keep them off.